A graduate student has just started his first unattended Claude Code job with `claude --bg --name "flaky-test-fix"` and a prompt. His shell is back, and he isn't sure how to check on the job or end it.

The answer is in the output. After starting a background session, Claude Code prints its short ID, followed by the `--name` value if one was given, and the commands for managing it:

```text
backgrounded · 7c5dcf5d · flaky-test-fix
  claude agents             list sessions
  claude attach 7c5dcf5d    open in this terminal
  claude logs 7c5dcf5d      show recent output
  claude stop 7c5dcf5d      stop this session
```

For a quick look he runs `claude logs` with the ID, and to enter the full conversation he uses `claude attach`. `claude agents` opens agent view, which is in research preview. If the service that hosts background sessions isn't already running, `Starting background service…` may print above this output.